Two things block the build of a Java subtitle-polishing service for a documentary studio. The studio uses Claude Models on Google Cloud (Anthropic managed), but the developer added the Vertex library out of habit, and the editor cannot tell which package a credentials class comes from.

The Anthropic Java SDK has a dedicated artifact for this offering: `anthropic-java-google-cloud`, which is in beta. It is distinct from `anthropic-java-vertex`, the artifact for Vertex. Add `anthropic-java-google-cloud` beside the main `anthropic-java` dependency and give it the same version, so `3.24.0` when `anthropic-java` is at `3.24.0`.

The `GoogleCredentials` class is not under `com.anthropic`. Its package is `com.google.auth.oauth2`:

```java
import com.google.auth.oauth2.GoogleCredentials;
```